**Q: How does the clinical-trial-protocol skill decide who gets counted when looking at side effects? And what's this "evaluable" group for?**

Side effects are analyzed in the Safety population. Anthropic's clinical-trial-protocol skill (anthropics/healthcare repository) defines it as all participants who received at least one dose, or a partial dose, of study intervention. These participants are analyzed as-treated, meaning by the treatment they actually received, and anyone randomized but never dosed is excluded. It is the primary population for all safety analyses.

The Evaluable population is optional. It holds participants with adequate data for a specific endpoint, meaning valid baseline and post-baseline measurements, and it is used for sensitivity analysis of that endpoint.